Inference hooks, which let an organization's security tools check prompts before they reach Claude, were announced on August 5, 2026 as a beta for Enterprise organizations. Two conditions follow from the announcement. The organization must have the Enterprise account type, and the person doing the setup must hold either the Owner role or the Primary Owner role.